People read the prose of a Claude Security report in the review or on the job summary of the plugin's GitHub Action. For that reason the prose must name every file from the repository root and carry no absolute machine paths. The directory holding the report, by contrast, is always addressed absolutely, as `<reports>/CLAUDE-SECURITY-<ts>`, with `<reports>` taken from the `reports` value in the probe file `.git/claude-security-probe.json`. Both path rules come from ci-review, the GitHub Action skill of the Claude Security plugin for Claude Code.